`cancel(batch.id)`, invoked on `client.messages.batches`, cancels the Message Batch with that ID in the Claude Ruby SDK. The ID is the `id` of the batch object returned by `client.messages.batches.create`, a value worth storing because a batch can take up to 24 hours. Among the result types that a batch entry can have, `:canceled` is one of four, along with `:succeeded`, `:errored` and `:expired`.

```ruby
client.messages.batches.cancel(batch.id)
```